**Q: I'm new to running a Claude for Government tenant and about to hook up single sign-on for the first time. Does anything have to be in place with our admin accounts first?**

Yes, there is a requirement on tenant administrators. Claude for Government release 2026.11.19.1 changed the first-time connection of single sign-on so that the tenant needs at least one tenant administrator whose email address is at a verified domain. Make sure that one of your tenant administrators has such an address before you start. The rule also continues after setup: once single sign-on is connected, the last tenant administrator with an address at a verified domain can't be removed. To remove that person, you first need another tenant administrator at a verified domain.